Anthropic first-party mode and third-party platform mode are the two deployment modes of Claude for M365, the add-ins for Excel, PowerPoint, Word, and Outlook. In Anthropic first-party mode, users sign in with their Claude accounts and requests go directly to Claude. In third-party platform mode, requests route through Amazon Bedrock, Google Cloud Vertex AI, Microsoft Foundry, or an LLM gateway.